**Our marketing site isn't ready, and our DNS is run by another team that takes ages. Does that block publishing a Linked billing app? Anthropic invoices us for API usage.**

Neither one blocks you. An organization with invoiced billing, where Anthropic sends invoices for API usage and the organization buys no prepaid credits, proves no domain when it publishes a Linked billing app. The app can also be published with no homepage at all. You can skip the DNS record that other organizations add to prove a domain.

One prerequisite remains: client authentication has to be set up for the app before you publish. These exemptions are specific to invoiced billing in the Claude Platform OAuth beta. For other organizations, the normal path includes a proven domain and a review by Anthropic.